**Am I right that with the Commit Commands Plugin I'm meant to use `/commit` while I work and save `/commit-push-pr` for the end?**

Yes, that is the pairing that the README of Anthropic's Commit Commands Plugin suggests: `/commit` during development, then `/commit-push-pr` when the work is ready. The first command creates a commit, while the second also pushes the branch and opens a pull request. The README's feature branch workflow shows the sequence:

```bash
# Develop feature across multiple commits
/commit  # First commit
# More changes
/commit  # Second commit
# Ready to create PR
/commit-push-pr
```

The pull request description draws on all commits in the branch, not just the latest, so the earlier `/commit` work is analyzed too.